Binary-response methods in the Anthropic C# SDK cover Claude API responses that shouldn't necessarily be parsed, with non-JSON data as the typical case. Their return type is `HttpResponse`, not a deserialized class such as the `Message` that a Messages call produces. `client.Files.Download` belongs to this group:

```csharp
using System;
using Anthropic;
using Anthropic.Models.Files;

AnthropicClient client = new();
FileDownloadParams parameters = new() { FileID = "file_id" };

var response = await client.Files.Download(parameters);
Console.WriteLine(response);
```

In this snippet, `response` is the `HttpResponse`.